**Multi-line text fields for Claude Code mods**

A mod that needs to collect more than one line of text in the terminal has been able to do so since October 15, 2026, when Claude Code 2.1.301 came out. Users break a line in two ways, Shift+Enter or a backslash followed by Enter, because plain Enter submits. The mod gets this field through `rows` on its `Input`.